Three tool names, `inspect_tool`, `execute_tool` and `discover_tools`, make up the full tool list of a service in the Claude marketplace on claude.com that offers official open data from the United States, the United Kingdom, Taiwan, Hong Kong, South Korea, Japan and Singapore. The service that exposes them is Twinkle Hub.